An IT administrator is documenting what a new transcription tool brings with it. His questions are simple: what pieces does it consist of, and which outside address does it talk to?

For the Video to Text plugin by Pagespool, the Claude marketplace lists two included components under "What's included." The first is named "Pagespool for Video Transcription," and it connects to api.pagespool.com. The second is named video-to-text, and its description covers the task itself: transcribing a video into a clean transcript with times and speakers, or into subtitles in SRT format. The administrator's record for Video to Text thus has two entries, and the host to write beside "Pagespool for Video Transcription" is api.pagespool.com.